When a candidate will work in a state or country that the employer's jurisdiction table does not yet cover, the missing legal research comes from the `wage-hour-qa` skill or from outside counsel. The skill reviewing the offer only raises a flag that research is needed; it does not carry out in-depth research on the new jurisdiction by itself. That is how `/hiring-review` is set up in Anthropic's employment-legal plugin, part of the claude-for-legal repository.